Two teachers are building a parent-night presentation from a grades spreadsheet. Hannah uses a Mac and Tom uses a Windows laptop. Tom tells her to look under Home for the Claude panel, but that is the Windows route.

The menu path for activating a Claude for M365 add-in depends on the operating system. On Mac, the add-in is activated in the Microsoft 365 app through Tools, Add-ins. On Windows, it is activated through Home, Add-ins.

Hannah therefore goes to Tools, Add-ins in both Excel and PowerPoint, while Tom uses Home, Add-ins. Activation matters for working across apps, where Claude reads from one app and edits another: each add-in, installed from the Microsoft AppSource, must be activated at least once before cross-app features are used. They also each turn on "Let Claude work across files" in the add-in settings and need a paid Claude plan.